**Sorting out tabs and moving between pages**

A graduate student in history has dozens of archive catalogues and journal articles open in Brave Browser and keeps losing track of them. She would like to know which actions Claude could use for handling tabs and which for moving from page to page.

The Brave (AppleScript) extension for Claude has tools for both. Five of them relate to tabs: `get_current_tab`, `list_tabs`, `close_tab`, `switch_to_tab` and `reload_tab`. Its navigation tools include `open_url`, `go_back` and `go_forward`.

The names line up with her chores. Seeing what is open corresponds to `list_tabs`, jumping to a catalogue to `switch_to_tab`, and clearing a finished article to `close_tab`. Visiting a new address corresponds to `open_url`, while `go_back` and `go_forward` cover stepping in either direction. Tab management and navigation are two of the abilities that the extension's Claude marketplace listing names.